**`vite-plugin-singlefile` in MCP Apps**

`vite-plugin-singlefile` is a Vite plugin that, in an MCP App project, bundles the UI and its assets into a single HTML file. MCP Apps are interactive UIs built on Model Context Protocol tools and resources. The plugin is a convenience and is optional. A developer may choose any other bundler, or serve unbundled files, on the condition that CSP (Content Security Policy) is configured, since the UI is rendered in an iframe with deny-by-default CSP.